**Confirming that nothing loosens the runner policies**

Kubernetes network policies add up, so another policy can give Claude Code self-hosted runner pods more access than intended. After the default-deny step of the switch to the Agent Proxy egress rule (public beta proxy), review every policy that touches those pods, not forgetting cluster-wide ones and those belonging to the network plugin. Your `spawn-runner` hook should look for the new policy too. In its `kubectl -n claude-runners get networkpolicy claude-runner-egress` check, write `claude-runner-default-deny` right after the first policy name. Deployments outside Kubernetes have nothing to do here.